An agency builds chatbots for pest-removal and locksmith businesses and passes API costs on to each client. Its bots run on Claude Fable 5.2 (`claude-fable-5-2`) with the Claude API's beta server-side `fallbacks` parameter pointing at `claude-opus-4-8`. The bookkeeper's formula prices every call at Fable 5.2 rates, even when the answer started on one model and finished on the other.

Such a call is billed in two parts. A decline that comes mid-stream, after output has begun, is charged at normal rates. The rescue, meaning the re-run on the fallback model, is charged at that model's own rates, here those of Claude Opus 4.8. Cache repricing is applied automatically, so the developer does nothing to trigger it.

A decline that happens before any output is a separate case, covered in Anthropic's "How refusals are billed" guidance, and the mid-stream rule shouldn't be assumed for it.